An IT administrator, Helen, is choosing hosted MCP servers for her design studio. She finds a listing named `io.github.my-username/weather` that points to `https://weather.example.com/mcp` and assumes the publisher must have proven ownership of that web address.

The MCP Registry, currently in preview, makes a narrower check. It verifies that the publisher controls the namespace in the `name` field of `server.json`, the server's metadata file. It does not verify that the publisher controls the remote URL. This holds with any authentication method, not only GitHub-based authentication.

For Helen, the listing shows that its publisher controls the `io.github.my-username/` namespace. It tells her nothing verified about who runs the endpoint at the listed URL, so she cannot treat the listing as proof of that.